A game studio's build engineer wants an agent that fixes broken asset scripts. During development he wants its tools to run on his workstation. For production runs, he wants them to run in the studio's AWS account. He wonders whether that choice has to be made once for the whole project.

With Claude Managed Agents on Amazon Bedrock (beta), the choice is made per session. The agent's built-in tools, called its agent toolset, run in a sandbox, and that sandbox sits either in your own AWS account or on your own machine.

He selects it when creating a session, by setting `environment_id` (the Python name) to an Amazon Resource Name (ARN). For the AWS account, he passes the ARN of his AgentCore Runtime or of one of its endpoints. For the workstation, he passes his Amazon Bedrock project's self-hosted environment ARN.